**I maintain dependency manifests for Python, C#, Go and Java teams. Can I assume Anthropic ships its MCP conversion helpers the same way in every SDK?**

No, the packaging differs by language. The client-side MCP helpers, which convert between Model Context Protocol (MCP) types and Claude API types when you manage your own MCP client connection, are delivered like this:

| SDK | Where the helpers are | Version requirement |
| --- | --- | --- |
| Python | the `mcp` extra | Python 3.10 or later |
| C# | the separate `Anthropic.Mcp` package | |
| Go | the `mcp` subpackage of the Go SDK | |
| Java | the separate `anthropic-java-mcp` artifact | Java 17 or later |

C# and Java therefore need an additional package or artifact, Python needs the extra named at install time, and Go pulls a subpackage. The Java artifact goes alongside the base `anthropic-java` dependency, which by itself supports Java 8.